Enthusiasm makes the strongest AI adopters easy to spot: they are having so much fun that they cannot help telling their peers, and they turn up in places like Slack channels. Handing out the tools and watching who takes to them had therefore been enough to surface champions without much difficulty, particularly among non-technical staff. Andy Fang, who described such people as "AI-pilled," gave Boris Cherny this account of DoorDash, where Fang is CTO, during an Office Hours interview.